A controller at a small crypto fund has registered her company's wallets in Tres Finance and wants to know what she will be asked before any on-chain data gets pulled. The `tres-data-collection-commit` skill, part of the TRES Finance plugin for Claude Code in the anthropics/claude-plugins-community GitHub repository, handles this step, which Tres calls a "Commit." Its worked examples show Claude keeping to a fixed order:

1. Run `get_viewer` to identify the org.
2. Ask whether to collect full data (transactions plus balances) or balances only.
3. Ask whether to cover all wallets or specific wallets.
4. Show a summary and wait for confirmation.
5. Run `triggerCommit` and report the result.

The skill says the selection steps must not be skipped, because its purpose is to capture the user's collection intent before the mutation fires. It requires the TRES Finance MCP to be connected.